`.decode()` is the fix for header values held as `bytes` when code moves to the `anthropic` Python SDK 1.x. That version raises an error on a `bytes` header value, a breaking change from 0.x, so each such value has to be decoded before it is handed to the SDK.

```python
# Before
extra_headers={"X-Job": b"nightly"}

# After
extra_headers={"X-Job": b"nightly".decode()}
```